Rosa runs an agent from an operator console where a staff member watches every session. In auto mode, tool calls are sometimes denied simply because the safety check isn't available, though the operator could have decided on the spot.

The TypeScript Agent SDK option `askWhenAutoModeCannotCheck` addresses this. It defaults to `false` and requires Agent SDK v0.3.339 or later. When `true`, those calls arrive at `canUseTool`, the custom permission callback, instead of being denied.

```typescript
import { askOperator } from "./console"; // Rosa's own CanUseTool function

const options = {
  askWhenAutoModeCannotCheck: true,
  canUseTool: askOperator,
};
```

She passes `options` to `query()`. The option should be set only when a person answers the callback, because an allowed call runs unchecked. Claude Code still denies some calls itself, such as when the check times out, and it denies all of them if the session loads any custom auto mode block rule.